`ModelUsage` is the TypedDict that describes each value in `ResultMessage.model_usage` in the Python Agent SDK. Import it from the `types` module:

```python
from claude_agent_sdk.types import ModelUsage
```

Its keys use camelCase because the SDK passes the value through unmodified from the underlying CLI process. They include `inputTokens`, `outputTokens`, `cacheReadInputTokens`, `cacheCreationInputTokens`, `webSearchRequests`, `costUSD`, `contextWindow` and `maxOutputTokens`. The `costUSD` value is an estimated cost in USD, computed client-side.